**`agents/daily-brief/agent.md`: the opening steps**

`agents/daily-brief/agent.md` is the file whose body holds the run steps of Anthropic's Daily brief quickstart. It tells the agent to begin by reading `preferences.md` fresh and to stop if that file says stop. The second step is reading state: `bookmarks.json`, which records where each source was last read; `ledger.md`, which records what was already reported; `notes.md`; and the last run record.